**Q: Someone told me hitting Esc twice in Claude Code opens the rewind menu. I tried it and it just erased what I was typing. Is my draft gone?**

Your draft is safe. Double `Esc` opens the rewind menu only when the prompt input is empty. Outside vim mode, if there is text in the input, pressing `Esc` twice clears that text and the menu stays closed. Claude Code saves the cleared text to your input history, so once you finish in the rewind menu, press `Up` to get it back.

In vim mode, press `Esc` twice from NORMAL mode to open the menu. Running `/rewind` is the other way in.